**When Anthropic's Python `validate_command` example says yes to a command, I log it as "safe". What does it return, and is my label fair?**

The label overstates it. This function screens commands that Claude requests through the Claude API's bash tool, and it returns a tuple: `(True, None)` on acceptance, or `False` plus a reason.

```python
import shlex

ALLOWED_COMMANDS = {"ls", "cat", "echo", "pwd", "grep", "find", "wc", "head", "tail"}
SHELL_OPERATORS = {"&&", "||", "|", ";", "&", ">", "<", ">>"}


def validate_command(command):
    try:
        tokens = shlex.split(command)
    except ValueError:
        return False, "Could not parse command"

    if not tokens:
        return False, "Empty command"

    executable = tokens[0]
    if executable not in ALLOWED_COMMANDS:
        return False, f"Command '{executable}' is not in the allowlist"

    for token in tokens[1:]:
        if token in SHELL_OPERATORS or token.startswith(("$", "`")):
            return False, f"Shell operator '{token}' is not allowed"

    return True, None
```

The four reasons cover a `ValueError` from `shlex.split`, an empty command, an unlisted executable and a shell operator. Acceptance means only that no obvious mistake was spotted, so isolate the session in a container or virtual machine.